**I declared only `fullscreen` for my MCP App, yet one customer sees it rendered right in the chat. I thought leaving out `inline` prevented that?**

It doesn't in every organization. A view, one rendered instance of your app's UI in Claude, declares its modes in the second argument of the MCP Apps SDK's `App` constructor:

```ts
{ availableDisplayModes: ["fullscreen"] }
```

In a conversation with the side panel, that list makes Claude show a card in place of the view. In an organization without the side panel, a view that lists `fullscreen` but not `inline` appears in the conversation. That could explain what your customer sees, so keep the app working without the side panel.